The owner of a landscaping firm likes how his proposed name came through an initial check and asks Claude to go ahead and submit the registration paperwork.

That request falls outside the `clearance` skill of the ip-legal plugin in Anthropic's claude-for-legal repository. The skill lists filing a trademark application among the things it does not do, and gives the reason in one line: "Filing is an attorney task; this skill informs the decision to file." What `/ip-legal:clearance` supplies is a triage memo that flags knockout issues (intrinsic bars such as a descriptive mark), similar marks and likelihood-of-confusion factors. It never concludes that a mark is clear. A registered trademark attorney evaluates before anyone adopts, files or invests in the mark, and the attorney handles the application itself.